A knowledge manager at a retailer has years of product documents and customer records, little idea how callers feel, and no good way to sort any of it. He asks what Humach's platform does with material like this.

Three functions of Humach's mAI Pilot platform, which is powered by Claude in Amazon Bedrock, work on content and data. As the Claude customer case study on Humach describes them, Custom Language Models (CLMs) process and index client-specific content, creating tailored knowledge bases for digital and human agents. Sentiment Analysis analyzes customer interactions for insights on sentiment and satisfaction. Content Classification categorizes and organizes large volumes of customer and business data for easy retrieval and analysis. For the manager, CLMs correspond to the product documents, Sentiment Analysis to the question of how callers feel, and Content Classification to the sorting.